A Mac fleet administrator at a physics department is puzzled. Her detection script looks for the app in `/Applications`, misses it on some machines, and on others reports the running program at a hidden path in the home folder.

Both results are normal for the Claude Science desktop app on macOS, which has closed now that Claude Science is in Claude. The app is named **Claude Science** and can be in the **Applications** folder or in the **Applications** folder inside the member's home folder, so her script should check both. Where the program runs from depends on how it opens. In a browser tab, it runs from a copy at `~/.claude-science/bin/claude-science`. In its own window, it runs from inside the app. The hidden path she saw belongs to members who used the browser tab.